Before leaving Claude in charge of unblocking a mobile app release, a developer named Oskar has a nagging doubt. Decisions on his team end up in a shared doc, bugs sit in a tracker, and discussion is spread over several channels. He isn't sure which of these Claude can actually see.

In Claude Tag, connections show Claude what tools a team uses and what information is at hand. Setting up an ongoing job includes connecting whatever Claude needs to read: the tracker, the channels where the work happens, and the docs where decisions land.

Oskar connects those three, and then confirms the result by asking Claude in the job's channel:

```
what can you access from here?
```

He compares the answer with his list. With access confirmed, he goes on to the next step, telling Claude the goal, what it owns and which decisions to bring to him.